**One round, annotated: trimming the cost of an invoice-extraction app**

A developer has a Claude-powered app that pulls fields out of invoices. Its quality score on a fixed eval is acceptable, and its cost is too high. The `/claude-api hillclimb` workflow covers this goal, because it is used just as often to push cost or latency down as to push quality up. The condition is that quality holds while the other number falls.

**The work.** The assistant runs the eval, reads the failures, edits the app's codebase and runs the eval again. In this round the edit shortens a prompt. The eval is left untouched.

**The message.** The chat receives a single update (the figures are illustrative):

> Ran the eval with the shorter extraction prompt. Quality score 0.91, unchanged; cost per case is down 8%. Next I'd remove the duplicate examples. Report: `report.html`

The update names what was run, the score, the next idea and a path to open. It leaves out the step number and the list of files written. Fuller detail lives in `report.html` and `narrative.md`.

**The decision.** This developer asked to be consulted, so the assistant makes one `AskUserQuestion` call with two related questions. A call may batch up to four, each with two to four concrete options and the preferred option first.

- Which change next? "Remove duplicate examples (Recommended)" or "Shorten the output format"
- Spend another round? "Yes, one more (Recommended)" or "Stop here"